Session duration analysis, as described in the Claude Code ROI guide in the anthropics/claude-code-monitoring-guide repository, looks at how long developers stay in Claude Code sessions in order to identify engagement patterns. The guide sorts sessions into three bands. Those under 5 minutes are classed as quick questions or fixes, those of 5-30 minutes as feature development, and those over 30 minutes as deep work sessions.